**I just opened the Claude Code base action's code for the first time and I'm a bit lost. Which files should I read to understand how it's put together?**

Start with two files, which the base action's CLAUDE.md in the anthropics/claude-code-action repository lists as its core components. The first is `action.yml`, the action definition. It defines the inputs the action accepts, the outputs it produces and the composite action steps. The second is `src/index.ts`, which CLAUDE.md labels "Prompt Preparation". That file runs Claude Code with specified arguments. In short, read `action.yml` to see the interface and steps that a GitHub workflow works with, then read `src/index.ts` to see where Claude Code is run.